Before approving a video feature for his company's customer portal, Derek, an engineering manager, wants to know which part draws the buttons on screen and which part actually carries the call.

The Zoom plugin for Claude lays out the architecture of the Zoom Video SDK UI Toolkit in layers. The toolkit sits inside the application's own frontend, whether that is React, Vue, Angular or vanilla JS. Its visible layer is a group of pre-built components: a video grid or gallery, a control bar, a chat panel, a participants list and a settings panel. Beneath them, the Zoom Video SDK is the underlying engine, responsible for WebRTC, media processing and session management. For Derek's portal, the on-screen controls come from the toolkit's components, and the media and the session itself are handled by the Video SDK underneath.